If Claude's web fetch tool should skip its cache, a Go developer turns caching off in the tool declaration. The setting is `UseCache: anthropic.Bool(false)`, and in the Anthropic Go SDK it belongs to the struct `WebFetchTool20260318Param`. Giving Claude the Anthropic-defined memory tool takes a different struct with a different version suffix, named `MemoryTool20250818Param`.

```go
webFetch := &anthropic.WebFetchTool20260318Param{
    UseCache: anthropic.Bool(false),
}
```